Asked to open a panel at a funders' conference, a moderator looks for a foundation leader's view on whether AI can improve relationships with grantees and do more than speed up paperwork. Vilas Dhar, President of the Patrick J. McGovern Foundation, offered one in the foundation's Claude Enterprise case study. He said philanthropy "has often worked at a disadvantage," navigating complex and important decisions "with technology that's not fit for purpose." Dhar called Grant Guardian, the foundation's tool for reviewing nonprofit finances, an early example of how AI systems like Claude can support a different kind of practice. In his words, that practice helps foundations "engage more thoughtfully, understand more deeply, and better align their work with the needs of partners at the frontlines of social change."